**Q: Web fetch: if I know a document's size in kB, can I estimate tokens from that?**

Roughly, yes. Typical figures for Claude's web fetch tool rise in step with the size of the content:

- An average webpage of 10 kB uses about 2,500 tokens.
- A large documentation page of 100 kB uses about 25,000 tokens.
- A research paper PDF of 500 kB uses about 125,000 tokens.

All three examples work out to around 250 tokens per kB, and the PDF equals about fifty average webpages. Treat these as approximate examples, not guarantees. The tool has no added fee on the Claude API, so these tokens are your cost, and the `max_content_tokens` parameter lets you cap them.